# Four mistaken beliefs about thinking on Claude Platform

Thinking is the reasoning that Claude does before answering, and it reaches an application in thinking blocks. The feature is stable on the Claude API and supports models such as `claude-sonnet-5-6` and `claude-fable-5-2`. These beliefs lead to poor designs.

**"Streaming exposes Claude's unedited thoughts."** It does not. Anthropic's example on the topic is called "Streaming thinking summaries," and the text it shows on arrival is a summary of Claude's thinking. No value of `display` returns the raw version. The rare team that needs raw thinking can contact Anthropic sales at sales@anthropic.com.

**"A summary can only be shown once the response is done."** A stream lets the application show the summary piece by piece, without waiting for the complete response.

**"An agent either thinks or calls tools."** One agent can do both. Claude can reason after a tool call returns and before it makes the next one. "Build an agent that thinks across tool calls," another Anthropic example, builds exactly this kind of agent. During such a tool loop, the application is required to store thinking blocks and send them back.

**"Reasoning disappears when the turn ends."** It does not have to. The inventory agent in that same tool-calling example carries its reasoning into the following turn. Outside a tool loop, sending thinking blocks back is recommended rather than required, because the models that keep earlier blocks make use of that reasoning. If the conversation moves to another model or platform, send the blocks unchanged. The API drops any block that the receiving model can't read and doesn't bill it, so not every switch preserves the reasoning.